One client of a developer-tools hosting company doesn't use the finished product at all. It pays the host for raw Claude API access and builds its own chatbot. The operations engineer filling in Anthropic's web form for this client can't find a field for the kind of access being sold.

The field is `access_type`, and the Claude Console can't set it. When onboarding a customer to Enterprise Frontier Safeguards (EFS) who buys API access from the platform, the user profile, the record representing that customer, has to be created with the API.

The name differs by SDK language. Java and PHP call it `accessType`, while C# and Go call it `AccessType`. The host's provisioning service is written in Go, so the engineer sets `AccessType` when creating the profile there.